**How do I control the size and speed of the fake replies in the Claude apps gateway's `load_test_mode`?**

The block, available from Claude Code v2.1.282 on the gateway server, has three fields:

```yaml
load_test_mode:
  enabled: true
  reply_tokens: 750
  reply_seconds: 9.5
```

`reply_tokens` is roughly the number of text tokens per canned reply, a whole number from 1 to 100000, default `750`. `reply_seconds` is the duration of a streamed reply, from 0 to 600, default `9.5`; `0` delivers everything at once. Non-streaming requests always get their reply at once.

`enabled` is the only required field, and the gateway refuses to start if the block omits it. Use `false` to turn the mode off while keeping your numbers. Never enable it on a gateway developers use, since no model gets called.